Get Federation Rule is a beta endpoint of the Claude API that retrieves one federation rule by its ID. A federation rule is an authorization rule that binds an external OIDC identity to Anthropic. The route is:

```
GET /v1/organizations/federation_rules/{federation_rule_id}
```

The request must carry an OAuth access token with the `org:admin` scope. Admin API keys are not accepted by this endpoint, so a caller who holds only an Admin API key has to obtain the scoped OAuth token first.